**Sonnet 5.6: how to ask for deeper or lighter reasoning?**

*Experienced with the older budget approach in Ruby. Some of our prompts are hard, some trivial. Which knob do I turn on Claude Sonnet 5.6?*

Turn `output_config.effort`, the Claude API request setting that controls thinking depth on Claude Sonnet 5.6, Claude Opus 5.6 and Claude Opus 5.5. The older knobs don't work on these three models. Thinking is always on, so a thinking budget returns a 400, and `thinking: { type: "disabled" }` returns a 400 at every effort. Either omit `thinking` or send `{ type: "adaptive" }`, which is equivalent.

Mind the default when you set nothing: effort is `medium` on these three models, whereas Claude Opus 5 defaults to `high`. To request `high` for your hard prompts on Sonnet 5.6, set it explicitly.